**`allowed_hosts` and web tool `allowed_domains`**

`allowed_hosts` is the host list of a cloud environment with `limited` networking in Claude Managed Agents (beta header `managed-agents-2026-04-01`). In such an environment, session create and update check a web tool's `allowed_domains` against it. An enabled `web_search` or `web_fetch` tool with an entry outside `allowed_hosts` makes session creation fail with a 400 error, and an update adding such an entry fails too. Add the host to `allowed_hosts` or remove the entry from `allowed_domains`.